A university lab runs its literature-review agent through Google Cloud (Anthropic managed). Amara, a graduate student, wants to read back what the agent did in one session. She has a project name, a workspace ID and a session ID, and does not know how to assemble them into an address.

The List Events endpoint of the Claude Managed Agents beta API returns a session's events, such as messages and tool calls. On Google Cloud (Anthropic managed) it is reached with a GET request to:

```
https://claude.googleapis.com/v1/projects/$ANTHROPIC_GOOGLE_CLOUD_PROJECT/locations/global/workspaces/$ANTHROPIC_GOOGLE_CLOUD_WORKSPACE_ID/invoke/v1/sessions/$SESSION_ID/events
```

Reading left to right, the path holds the project, the `global` location and the workspace ID. Then come `/invoke` and the normal API path, `/v1/sessions/$SESSION_ID/events`. Amara adds the headers `anthropic-version: 2026-10-21` and `anthropic-beta: managed-agents-2026-04-01`, plus a Google application-default access token as the bearer token.